# Early Exits in Claude Code Hook Scripts

Two example scripts in the hook-development reference of plugin-dev, Anthropic's toolkit for building Claude Code plugins, share a structure. Each decides first whether it has any work to do, leaves with `exit 0` if it doesn't, and only then reads the hook input.

In the Temporarily Active Hooks pattern, the deciding condition is a flag file, a marker whose existence enables the hook:

```bash
FLAG_FILE="$CLAUDE_PROJECT_DIR/.enable-security-scan"

if [ ! -f "$FLAG_FILE" ]; then
  # Quick exit when disabled
  exit 0
fi
```

The Configuration-Driven Hooks pattern bases the decision on a setting loaded from a JSON file, whose path the script holds in `CONFIG_FILE`. All checks are skipped unless `strict_mode` equals `"true"`:

```bash
if [ "$strict_mode" != "true" ]; then
  exit 0
fi
```

Defaults matter here, and the script defines them twice with matching values. When the file exists, jq's `//` fallback operator provides them, as in `jq -r '.strictMode // false' "$CONFIG_FILE"` and `jq -r '.maxFileSize // 1000000' "$CONFIG_FILE"`. When the file is missing, plain assignments do the job: `strict_mode=false` and `max_file_size=1000000`. Either way, an unconfigured project takes the early exit.

Past the gate, both scripts begin with `input=$(cat)` and then ask jq for different things. The flag-file script extracts a path with `jq -r '.tool_input.file_path'` and passes it to an example command, `security-scanner "$file_path"`. The configuration-driven script measures the content with `jq -r '.tool_input.content | length'` and compares the result to the configured maximum file size.